The agent map drawn by `/review-commerce-agent`, a command in the commerce-builder Claude Code plugin (anthropics/commerce-agents), has ten rows: Loop, Rules, Tools, Request, Content, Writes, Figures, UI, Sessions and Evals. Loop records who owns a conversation: one model, a router in front, or a hand-off. Rules notes where each rule lives. Tools lists the tools, including whether any places an order, charges or applies a change. Request covers what varies within a conversation, where the cache marks are and what turn two's usage reports. Content captures what text reaches the model and what is done to it first.